**Design note: a long-running Claude API agent that uses thinking**

This agent holds long conversations, calls tools, and streams its output to users through a proxy. It uses thinking, the reasoning Claude does before responding. Four decisions shape the design.

**Settings stay fixed per conversation.** We choose `thinking.type` and the top-level effort when a conversation starts and keep them to the end. Both are part of the prompt that is cached, so changing either can make cached content stop matching and cache hits drop. When one stage of the work needs a different effort, we use per-message effort, which changes effort partway and keeps the cache.

**Users see activity between tool calls.** On Claude models that write progress updates, the notes between tool calls are returned as thinking blocks. Those blocks are empty by default, which makes the agent seem silent while it works. We show progress updates to fill that gap.

**Timers reset on every event.** A stream can time out while Claude thinks, at either the client or the proxy. Both components restart their timer on each stream event. Raising the timeout is the other accepted fix, and we keep it for any component whose timer we can't reset.

**Exhausted output limits are resumable.** The `max_tokens` limit covers thinking and text together. When thinking consumes all of it, the agent uses Resumable Messages, which lets Claude continue the same reasoning in another request.